**Q: Reviewing a colleague's pull request that registers a customer's EFS bucket over the Admin API. What should I look for?**

Check three things. The request should be `POST /v1/organizations/external_storage`, since a customer's Enterprise Frontier Safeguards (EFS) bucket uses the same Admin API calls as customer-owned storage on Claude Platform. It must set `user_profile_id` to the customer's user profile ID: that value can't be added later, and without it other customers' data can end up in the bucket. Finally, look at authentication. The call needs the credential for storage requests (Amazon S3 or Cloud Storage, matching the bucket), not the credential that your code uses for customer onboarding calls.